**Q: In the Zoom Cobrowse SDK config, I assumed annotations and masking are both simple on/off flags. True?**

Only annotations work that way. According to the Cobrowse SDK API reference in the partner-built Zoom plugin (Anthropic's knowledge-work-plugins repository), `features.annotations` is a boolean, and its job is to enable annotations.

The masking option has a different type. `masking.selectors` is an array, and its items are the CSS selectors to mask, so it names what gets masked instead of taking true or false. The two options sit in the same config object, the one passed at initialization in `new ZoomCobrowse(config)`.